**Q: I assumed each Managed Agent cookbook in anthropics/financial-services keeps its own copy of the system prompt and skills. Does it?**

It doesn't. `managed-agent-cookbooks/` has one directory per named agent, and the `agent.yaml` in each points its system prompt and skills back to `../../plugins/agent-plugins/<slug>/...`, the agent's plugin directory. The Claude Managed Agent template therefore uses the same material as the Cowork plugin.

```
managed-agent-cookbooks/<slug>/
├── agent.yaml
├── subagents/*.yaml
├── steering-examples.json
└── README.md
```

The other entries are the `subagents/*.yaml` files, which define depth-1 leaf workers, a `steering-examples.json` file, and a `README.md` that gives the agent's security tier and handoff notes.